Picture a company whose developers call the Claude Messages API while other staff work in Claude for Work, Cowork, Claude in Chrome or claude.ai Enterprise seats. Human views by Anthropic employees can be recorded for the covered API content, but those four products are excluded. Claude Free, Pro, Max and Ultra, the consumer plans, are excluded as well. These boundaries belong to Access Transparency, which reports through the Compliance API.